**How to run a preflight check before a compaction request (Python)**

Several request shapes are not accepted together with `compaction`, the parameter that asks Claude for an on-demand summary (beta header `compact-2026-09-04`, Messages API). This helper inspects a request body, held as a plain Python dictionary, before you add that parameter.

```python
def compaction_blockers(body):
    problems = []
    if "context_management" in body:
        problems.append("context_management is set")
    budget = body.get("output_config", {}).get("task_budget", {})
    if "remaining" in budget:
        problems.append("task_budget.remaining is set")
    for message in body["messages"]:
        if isinstance(message["content"], str):
            continue
        for block in message["content"]:
            if block.get("type") == "tool_result" and block.get("status") == "running":
                problems.append("running tool_result in messages")
    return problems
```

1. **Context management.** This field configures threshold compaction and context editing, and it can't share a request with `compaction`. The conflict outlasts the compaction call: threshold compaction (`compact_20260112`) can't run on a request carrying a signed block.
2. **Task budget.** Sending `output_config.task_budget.remaining` with `compaction` returns a 400 error. Requests that carry the block get the same error, so repeat this check on later turns.
3. **Async tools.** A `tool_result` block with `status: "running"` in `messages` causes a 400 error. The check reads the history rather than the tool's live state, because the error persists while the block stays in `messages`, even once the tool has finished.

Don't treat the token counting endpoint as a test of the `compaction` parameter, since it ignores that parameter. Its one exception is the third case: a token counting request that sets `compaction` and includes a running `tool_result` gets the same 400 error.